A user who uploads a base agreement and several amendments is meant to receive a change summary or a provision trace, without the intermediate notes behind it. Those notes take the form of a working index, which Claude is told to assemble first and use internally to drive the final output. The instruction to keep the index out of the user's view belongs to the read-and-index step of amendment-history, a skill in the commercial-legal plugin of Anthropic's claude-for-legal repository.